**Q: I thought MCP servers in Claude Code were only for pulling in docs. What else do teams hook up?**

Documentation is just one use among several. MCP servers are how Claude Code connects to internal tools, data sources and APIs that it can't otherwise reach. In its May 2026 article on how Claude Code works in large codebases, Anthropic reports that the most sophisticated teams built MCP servers exposing structured search as a tool that Claude can call directly. Other teams connect Claude to internal documentation, ticketing systems or analytics platforms. Anthropic also lists building MCP connections before the basics are working as a common mistake.